The client-report skill, which produces client-facing performance reports in Anthropic's anthropics/financial-services repository, includes an activity summary as Step 6 of its workflow. That summary covers five items: trades executed during the period, contributions and withdrawals, dividends and interest received, fees charged, and rebalancing activity. In the finished report it takes one page.